**Handling `cursor_position`**

Calls to `cursor_position` take no parameters, so `input` is an empty object. This member of Claude's `computer_toolset_20260801` toolset asks where the cursor currently is:

```json
{
  "type": "tool_use",
  "id": "toolu_01Ekh3vqB6yTs2mNc4Rw8pLd",
  "name": "cursor_position",
  "toolset_name": "computer",
  "input": {}
}
```

Your application answers with a short text result, for example `X=512, Y=384`. The numbers are measured in the pixel space of the full-display screenshots that you return.